Workout plans in a fitness-coaching app now arrive noticeably sooner. The developer kept four changes to the app's Claude API workload to get there, and a teammate reviewing the pull request asks how much each one contributed. Her notes show only the total.

The measured latency search, a staged method for weighing many speed changes on an eval, has a stage for that question. After the two results are chosen (the best setup at no more than today's cost, and the best within the cost limit per task), each kept change is removed once. Measuring the setup without a change gives that change's share of the improvement.

For the fitness app this means four removals, one per kept change. The removal stage is sixth of seven: it follows the choice of results and comes before both results are re-run in a fresh pass for the reported numbers.